The judge output format in the Claude Cookbook guide "Retrieval augmented generation" (published July 2, 2024) has three XML tags. During end-to-end evaluation, a judge model compares each generated answer with a reference called the Correct Answer. It writes its reasoning in `<explanation>` tags and a true or false verdict in `<is_correct>` tags, and it wraps both in `<content>` tags. In the recorded run, Claude 3 Haiku generated the answers and Claude 3.5 Sonnet served as the judge.

```xml
<content>
<explanation>The Generated Answer is correct. ...</explanation>
<is_correct>true</is_correct>
</content>
```